`carried no per-session secret` is the message that `on-work.sh` logs before it exits with code 1 in two of the self-hosted sandbox demos in anthropics/claude-quickstarts, `docker-memory/` and `openshell/`. The script is what the host's poller runs for each claimed session. The message means the environment issued no per-session token, so the sandbox would start with no credential. Memory needs that token. The runbook's fix is to use the `docker/` demo on that environment.